**Two substitutions when porting an application to a self-hosted server**

Describe the task in an ordinary message event, and upload skills of your own, with each skill's files under a single top-level folder such as `my-skill/SKILL.md`. An application moving to a self-hosted Claude Managed Agents server makes these swaps if it relied on rubric grading or on ready-made skills. The message event has this shape:

```python
{"type": "user.message", "content": [{"type": "text", "text": "List the files in the working directory."}]}
```

The features being replaced are unavailable there: outcomes, whose `user.define_outcome` event returns a `400` error, and the prebuilt skills from the hosted Skills guide's examples.